Status 400 from List chats, the Compliance API chat list for Claude Enterprise, covers three known parameter conflicts. The first is an organization-wide `after_id` cursor that was issued under one `order_by` value and is then sent under the other. The second is `order_by=updated_at` in a request that also has `user_ids[]`, since user-filtered queries sort only by `created_at`. The third is `user_ids[]` paired with any `updated_at.*` bound: this pairing is deprecated, and it is rejected with a 400 error after September 22, 2026.